Two administrators compare transcripts from their separate organizations. Rosa's contain a notice that some earlier conversation history was held back, while Henrik has never seen one. Rosa worries that the user's latest question was dropped as well.

Both read local sessions through the Compliance API endpoint `GET /v1/compliance/apps/sessions/local/{local_session_id}/messages`. Rosa's notice is a message whose `provenance.type` is `synthetic_marker`, meaning the endpoint generated it and neither party sent it. The endpoint emits this marker when a request re-sent earlier turns as history and those turns were withheld because they cannot be dated against the child organization's data-retention period.

This happens only for organizations with a finite retention period, so Henrik would not see it if his organization has none. The request's new user input after its last assistant turn is not affected by the withholding. Since markers have other causes too, Rosa should read the marker's text, which names the cause.